**Missing-scope error while working with Zoom recordings**

If listing a user's Zoom recordings fails for lack of a scope, the scope to add is `cloud_recording:read:list_user_recordings`, which the Zoom MCP server's `recordings_list` tool requires. A failure of the same kind while retrieving a recording's resources calls for `cloud_recording:read:content`, the scope behind `get_recording_resource`. These two fixes appear in the troubleshooting guidance of the zoom-mcp skill, part of the partner-built Zoom plugin in Anthropic's knowledge-work-plugins repository.